**Extra guidance for choosing scopes in an MCP client**

While working out which scopes to request after a scope-related error, an MCP client merges what it asked for earlier with what the present challenge names. A client that also wants advice on initial scope selection is permitted (MAY), though not required, to look it up during this step of step-up authorization. The Model Context Protocol authorization specification (2026-07-28) provides that advice under the name Scope Selection Strategy.